**Which header a tunnel listing can't omit**

Access to the Claude API's Tunnels API depends on one value, `mcp-tunnels-2026-06-22`, which has to be among the entries of the `anthropic-beta` header. A `GET /v1/tunnels` (List Tunnels) request can also carry an API version in `anthropic-version` and, optionally, a string in `anthropic-workspace-id`. Because the Tunnels API is a research preview, changes can come with no deprecation period.